**Respond in all channels versus Respond in channels**

**Respond in all channels** takes the place of **Respond in channels** on the Claude Tag **Slack** page in two cases: on the Enterprise plan, and in a Team organization whose Slack configuration can't be expressed as one on-or-off choice. Where it appears, each workspace page and each channel page also has its own enable switch and its own **Claude Tag version** setting.